**Self-check quiz: maintaining the limits of a non-promptable Claude offering**

An offering built on Claude counts as non-promptable only when the product enforces limits on it. These questions cover the upkeep of those limits.

**1. Which five practices keep the limits working?**
They are screening requests and replies, checking for workarounds, testing the limit, monitoring the limit, and fixing gaps in the limit.

**2. A wine shop's pairing tool screens customer messages but never looks at Claude's replies. What is missing?**
Half of the screening is missing. A lightweight model should check both what end customers send and what Claude returns, and anything outside the pairing task should be declined. For the input side, Anthropic's "Mitigate jailbreaks and prompt injections" guide explains how to run the check.

**3. The shop tried to break its limit before launch. It has since rewritten the prompt but kept the same model. Is another test needed?**
Yes. A change to the model, the prompt, or a feature each calls for a new attempt to break the limit, so the rewritten prompt is reason enough.

**4. The new test ran and nobody wrote anything down. Is the practice complete?**
No. The team should keep a record of the results.

**5. A test exposes a gap, and the team can't fix it promptly. How should the shop classify the tool?**
The shop should treat the tool as promptable, and the requirements for promptable offerings then apply. "Requirements for promptable and non-promptable offerings" lists what a promptable offering requires.